Orientation, supports and layer settings for 3D-print jobs are chosen by an agent on `claude-haiku-5-5`. The developer wants a sentence to send when the agent is about to settle on a layout without asking the stronger model it was given.

With the advisor tool (beta, Messages API, header `advisor-tool-2026-03-01`), the working model is the executor and the model it consults is the advisor. The sentence is the nudge, an ordinary user message sent only when no advisor call has happened yet. In Python:

```python
NUDGE_TEXT = (
    "You have not consulted the advisor yet. If the task has a non-obvious "
    "design decision or a failure mode you haven't ruled out, call advisor "
    "now before committing to an approach."
)
messages.append({"role": "user", "content": NUDGE_TEXT})
```

The wording names two triggers, a non-obvious design decision and an unexcluded failure mode, and asks for the call before commitment. Leave it out for Opus executors, and when the system prompt already tells the model to call sparingly.